**Avoiding extra turns in commerce agents**

A conversation opened from a product page or campaign dashboard is likely about that page, so placing its data in the session context lets the agent answer without spending another turn. Independent queries, such as searches for multiple products or lookups across many policy docs, need not burn additional turns either: the model issues them together, and a single user message carries back an array of tool results. Anthropic's "A guide to the anatomy of effective commerce agents" presents these as loading likely context up front and parallel tool use.